**I sent my prompt in Claude Cowork and it came back with questions instead of a chart. Did I do something wrong?**

No, that's expected. After your initial prompt in a Claude Cowork task, Claude may ask questions before it gets going, such as what to focus on or how to structure the output. It's worth answering them, because your replies help Claude produce a more finished result.

From there, Claude lists its steps and marks each one done as it works, so you can follow along while it, say, extracts revenue from your board decks, pulls economic data from the web and builds the comparison chart. If you'd also like to approve the approach up front, ask Claude in your prompt to share its plan and wait for your OK.